If you built a design system at claude.ai/design and can't find it when starting a prototype, it needs migrating first. Go to the Artifacts page in Claude and migrate it there. This step is the prerequisite for a set of colors, type and components from standalone Claude Design to show up in the + > Design system menu.